**Planning memo: moving our chat summarizer from Claude Haiku 4.5 to Claude Haiku 5.5**

**Why now.** The summarizer runs on Claude Haiku 4.5, which dates from October 15, 2025 and is marked Active (legacy). Nothing is broken and the model remains available, but Anthropic suggests considering a move to the current Haiku model, Claude Haiku 5.5.

**How much time we have.** Retirement of Claude Haiku 4.5 will come no sooner than October 15, 2026. That is the earliest possible date, so it should be read as a floor and not as a scheduled shutdown.

**What we gain.**

| | Claude Haiku 4.5 | Claude Haiku 5.5 |
| :-- | :-- | :-- |
| Context window | 200K tokens | 1M tokens |
| Max output (synchronous Messages API) | 64K tokens | 128K tokens |
| Input / output price per million tokens | $1 / $5 | From $0.10 / $0.50 |
| Thinking | Extended | Adaptive |
| Default effort on the Claude API | Not supported | `medium` |
| Reliable knowledge cutoff | Feb 2025 | Jun 2026 |

The Claude Haiku 5.5 price is a "from" figure, so the budget should treat it as a starting point.

**What needs engineering attention.** The two models handle reasoning differently. Today we turn on manual extended thinking for Claude Haiku 4.5 with `thinking.type: "enabled"` and set `budget_tokens` ourselves. That model has neither adaptive thinking nor the effort parameter. Claude Haiku 5.5 uses adaptive thinking, in which the model chooses how much to think and the effort parameter steers that choice. Extended thinking with a hand-set `budget_tokens` is the mode of earlier models, so our thinking settings are the first item to review against the Claude Haiku 5.5 migration guide.